**cURL request for a `wag` vault credential**

`/v1/vaults/{vault_id}/credentials` on a self-hosted Claude Managed Agents server accepts a JSON body with `display_name` and `auth` to add a credential for workload authorization grants (beta):

```bash
curl -sS --fail-with-body "$ANTHROPIC_BASE_URL/v1/vaults/vlt_011CZkZDLs7fYzm3hXhGLUvx/credentials" \
  -H "x-api-key: $ANTHROPIC_API_KEY" \
  -H "anthropic-version: 2026-10-21" \
  -H "anthropic-beta: managed-agents-2026-04-01,self-hosted-2026-12-01" \
  -H "content-type: application/json" \
  -d '{
    "display_name": "Tickets",
    "auth": {
      "type": "wag",
      "mcp_server_url": "https://mcp.example.com/tickets",
      "scope": "tickets:read"
    }
  }'
```

The version header is `2026-10-21`, and the beta header lists two names. On a server that uses single sign-on, `Authorization: Bearer <token>` takes the place of the `x-api-key` header.